`SDKERR_NO_PERMISSION` is the result of `CanStartRecording(false, 0)` that makes the Zoom plugin's Windows local recording example ask the host for permission. On that value it calls `RequestLocalRecordingPrivilege()` and returns false. `SDKERR_SUCCESS` means recording can start, and every other error is logged as being unable to record.

```cpp
SDKError err = g_recordController->CanStartRecording(false, 0);

if (err == SDKERR_SUCCESS) {
    std::cout << "Can start recording" << std::endl;
    return true;
} else if (err == SDKERR_NO_PERMISSION) {
    std::cout << "No recording permission - requesting..." << std::endl;
    
    // Request permission from host
    g_recordController->RequestLocalRecordingPrivilege();
    return false;
} else {
    std::cerr << "Cannot start recording: " << err << std::endl;
    return false;
}
```